Relationship Signals, part 2 of the `/pre-meeting` template in Anthropic's Claude for Financial Advisors plugin, has three entries. One records anything suggesting concern or dissatisfaction. Another covers life events and upcoming personal dates: birthdays, anniversaries, family milestones, health, job change and home purchase. The third offers personal talking points. Each entry cites where it came from, such as a meeting date or ID from the meeting-intelligence tool or a field in the customer relationship management (CRM) system. Concerns and life events read "none noted" when there are none.